In `/new-sdk-app`, the agent-sdk-dev plugin's command for creating a Claude Agent SDK application, `$ARGUMENTS` holds what the user passes to the command. When it is provided, Claude is told to use it as the project name and not to ask "What would you like to name your project?" The question about agent type has its own exit: it is skipped if the project name was sufficiently detailed.

```bash
/new-sdk-app my-project-name
```

Here `my-project-name` becomes the name of the project.